# Review of a setup note: re-enabling LSP recommendations in Claude Code

A teammate drafted this note for developers who stopped seeing Claude Code's **LSP plugin recommendation** dialog, the terminal prompt that offers to install a language server plugin:

> To get the dialog back, delete `lspRecommendationDisabled` from `~/.claude.json`. That restores it whichever option you picked.

**Comment 1: one key is missing.** The file is right, since `~/.claude.json` is Claude Code's own configuration file. The fix, though, is to remove two keys, and it's the same whether the developer chose **Disable all LSP recommendations** or ignored the dialog five times:

```
lspRecommendationDisabled
lspRecommendationIgnoredCount
```

**Comment 2: "whichever option" is wrong.** The three ways of declining have different scopes. **Disable all LSP recommendations** silences the dialog for every language. **Never for this plugin** silences it for a single plugin. **Not now**, like pressing **Esc**, only closes the dialog, and a later session can offer the same plugin again, so nothing needs editing.

**Comment 3: the per-plugin case needs its own step.** A refusal made with **Never for this plugin** is stored in a list named `lspRecommendationNeverPlugins` in the same file. Entries are ids in the form `name@marketplace`. Someone who refused the Go plugin and now wants it offered removes `gopls-lsp@claude-plugins-official` from that list.

**Suggested text:**

> Disabled everything or ignored five dialogs: remove `lspRecommendationDisabled` and `lspRecommendationIgnoredCount` from `~/.claude.json`. Refused one plugin: remove its id from `lspRecommendationNeverPlugins`. Chose **Not now**: a later session can ask again.